**I'm raising a resource's schema `Version` again in the Anthropic Terraform provider. An upgrader from the previous version alone should be enough, shouldn't it?**

It isn't. When a pull request to anthropics/terraform-provider-anthropic relies on the state-migration exception, REVIEW.md has reviewers check that there is an upgrader (a `StateUpgrader`) from every earlier `Version`, not only the latest. A `Version` raised without an upgrader from every earlier version makes decoding existing state fail outright. Reviewers also check the upgraders' contents: every stored value has to arrive with the same meaning, with none dropped or reinterpreted, since an upgrader that loses or reinterprets a value corrupts state quietly. If either condition is unmet or unshown, the change gets a blocking finding.